Extended output, the beta enabled by the `output-300k-2026-03-24` header, has two conditions. First, it functions only on the Message Batches API, the asynchronous interface for submitting many Messages requests together. Second, the chosen model must have a batches ceiling listed in the output limits table. Claude Opus 5.5 (`claude-opus-5-5`) is one model that can be used for it.